The author of an HTTP client library keeps connections open for reuse. Testing it inside a sandbox, she sees unused ones drop after a few seconds, and she worries that a slow server reply will be cut off too.

With `tlsTerminate`, Anthropic Sandbox Runtime (srt) closes idle tunnels, meaning those past their handshake with no request on them and nothing queued for the client, and frees their slots. A tunnel is closed 10 s after its ClientHello if no whole request head has arrived, and 6 s after a response if no request has followed. The 6 s is 1 s later than the `Keep-Alive: timeout=5` that responses carry. A slow reply does not make a tunnel idle: once a whole request is in, it may wait for its response without limit.